Bubble Letter Generator, a Claude marketplace plugin that turns names, words or the alphabet into bubble letters, shows two items under "What’s included" on its listing. One is "Pagespool for FontForge", which connects to `api.pagespool.com`. The other is a component named `bubble-letter-generator`, which comes with a description of the requests it is meant for.